One header value stays the same whether an agent is built on `claude-opus-5-6`, `claude-sonnet-5-5` or any other model that Claude Managed Agents supports. No model offers the built-in shell, file, search and web tools outside beta, so a request that relies on them has to carry a beta header. The required value is `managed-agents-2026-04-01`, and the tools that it covers are known together as the agent toolset.